The feature-risk-assessment skill in Anthropic's `product-legal` plugin has a precedent part that asks whether another company has done something similar and what happened. An uneventful outcome counts as "useful, not dispositive", meaning it informs the analysis without settling it. A bad outcome prompts two further questions: what was different about that company's situation, and does it apply here? The skill cautions against overweighting precedent, reasoning that regulators change priorities and that one company getting away with something does not mean the next one will.